**`claude_project_created`, `claude_project_archived` and `claude_project_deleted`**

`claude_project_created`, `claude_project_archived` and `claude_project_deleted` are activity types in the Claude Compliance API feed served by `GET /v1/compliance/activities`. They record, respectively, that a Claude project was created, archived or deleted. Every one of them includes `claude_project_id`, a string holding the tagged ID of the affected project, for example "claude_proj_01HX...". Their response objects are `ClaudeProjectCreated`, `ClaudeProjectArchived` and `ClaudeProjectDeleted`.